An engineer who sees MCP requests failing three minutes after an Owner cut off a leaked credential on a Claude Enterprise MCP tunnel may be seeing leftover connections. Whoever holds the revoked connect token can still take requests while connections opened before the revoke remain up, and such requests can fail. Those connections close within about 5 minutes in the usual case. During an outage of Anthropic's token check, they close within 1 hour, so failures can continue for longer.